A product counsel preparing a launch generates a privacy assessment for a location sharing feature, and the result looks nothing like the ones her team normally writes. She remembers rushing through setup without supplying an example.

That explains it. In the `privacy-legal` plugin from Anthropic's claude-for-legal repository, a generated PIA takes its format from the seed PIA, the reference document provided during setup. When no seed PIA was given, the plugin falls back on a generic structure.

The fix is to re-run setup, this time with a reference PIA she is happy with at hand:

```
/privacy-legal:cold-start-interview
```

Once the plugin has read that document, she can generate the assessment again in her house format:

```
/privacy-legal:pia-generation "Location sharing feature"
```

The new PIA is still a draft for attorney review.